Every Sunday, Kwame starts a new week's meeting prep in Claude Cowork and explains the same things again: how he likes agendas laid out and how he prefers to prepare. He is a nonprofit director who does this weekly, and each new Week-of folder feels like starting over.

Since he runs week-ahead prep every week, he should create a project from the parent folder. His weekly folders, such as Week-of-2026-04-27, sit inside a folder called Planning, so Planning is the parent he builds the project from. With the project in place, his agenda format and prep preferences stay attached from one week to the next. Each week still gets its own Week-of folder, where the week-ahead doc, the per-meeting agendas and his notes collect.